One search took noticeably long during a site reliability engineer's test run. She wants to know how much of the wait was the server's work and how to find that same call in the server's logs.

The response of Glean's `POST /rest/api/v1/search`, described in the enterprise-search skill of Anthropic's anthropics/claude-tag-plugins repository, carries both answers. `backendTimeMillis` is the server processing time, and `requestID` exists for correlating server logs. Piping the response through `jq` extracts them:

```bash
jq '{requestID, backendTimeMillis}'
```

The response has five more fields. `results` is the array of hits, ranked best-first. `trackingToken` at the top level is a token for the search as a whole. `cursor` is passed back verbatim to get the next page, and `hasMoreResults` says whether such a page exists. `facetResults` holds facet bucket counts; real Glean returns it, but it is optional elsewhere, so her tooling should tolerate its absence.